An investment analyst has a habit of distrusting user counts that come without dates or any sign of revenue. Looking at tools that let non-programmers build apps, she asks two things: how fast did the audience grow over a defined period, and was anyone paying?

Anthropic's case study on Base44, a platform that turns natural language descriptions into functional applications, gives a figure for each. The user base grew sevenfold from June to September 2025, which the case study presents as 7x growth in one quarter. On the paying side, it reports more than 1,000 new paying subscribers joining daily.

The two numbers measure different things, so she records them separately: the sevenfold figure describes the whole user base over those months, and the daily figure counts paying subscribers. Both go in her notes as claims of Anthropic's Base44 case study.